Need to halt dozens of agents that are reviewing documents in parallel on Claude Managed Agents (beta)? Direct the request at the session's agent and have it stop the workflow run, the background execution that created those agents' threads. Watching them takes nothing special, since listing, reading and streaming work as they do for any child thread. When one of the agents makes a tool call that your client must answer, the place to respond from is the primary stream.